A fresh cloud notebook at a film festival throws `ValueError` as soon as an organizer sets up Claude on Amazon Bedrock to draft program blurbs. The keys were supplied, but nothing names an AWS region.

The Python `AnthropicBedrock` client, imported from `anthropic`, resolves its region in order. It uses `aws_region` if given. Otherwise it reads `AWS_REGION` / `AWS_DEFAULT_REGION`, then the region of the boto3 session or AWS profile, including `~/.aws/config`. When all of these come up empty, it raises `ValueError`. Passing the region fixes the notebook:

```python
from anthropic import AnthropicBedrock

client = AnthropicBedrock(
    aws_access_key="<access key>",
    aws_secret_key="<secret key>",
    aws_session_token="<session_token>",
    aws_region="us-west-2",
)
```

Include `aws_session_token` when the credentials are temporary. To call models numbered 4.6 or lower, install with `pip install -U "anthropic[bedrock]<2"`, because they don't support the newest SDK's default API version, `2026-10-21`, on Bedrock.